The first trial of an automated reviewer on a large monorepo ends early: exit code 1 and `error_max_budget_usd` in the output. The platform engineer running it is tempted to schedule the job anyway, hoping that tonight's run will pick up where this one stopped.

It won't. In `scheduled_review.py`, the Claude Cookbook's scheduled repository reviewer for the Claude Agent SDK in Python, the first run is a cold review, a full pass that establishes the baseline later runs resume from. A cold run that can't fit its budget never establishes that baseline, so every scheduled cycle repeats the same failure.

The cold review's spending cap is `FIRST_RUN_BUDGET_USD`, set at the top of the script. He raises it, runs the script by hand again, and adds the crontab entry only once the output shows `REVIEW-RUN-COMPLETE: cold`. Follow-up runs have a separate cap, `FOLLOW_UP_BUDGET_USD`.